**Q: Does any workspace membership let a key call Claude's Messages endpoint? I'm assigning roles and figured Workspace User was enough.**

It isn't. On the Claude API, the Workspace User and Workspace Billing roles can't send Messages requests. A personal or service account key acts as its owner, so the owner's role in the workspace named by the `anthropic-workspace-id` header decides what the request may do.

When that role doesn't allow the request, the API returns a 403 `permission_error`, with a message such as "The account linked to this API key does not have permission for this endpoint." Anyone whose key has to send Messages requests needs a role in that workspace that allows API use, and an organization admin can change the role.